**Q: Several Claude Code slash commands that work together. Design rules?**

The command-development skill of the plugin-dev plugin (`anthropics/claude-plugins-official`) gives four command composition best practices in `advanced-workflows.md`. Single responsibility asks that each command do one thing well. Composable design asks that commands work together easily. Standard interfaces call for consistent input/output formats. Loose coupling means that commands don't depend on each other's internals.

The same document's deployment example spreads one workflow over four commands, one each for initializing, validating, executing and cleaning up. They share the file `.claude/deployment-state.local.md`.